**Look only, ask first, or reconcile everything tracked**

Working on Managed Agents files raises three different needs. For a read-only look at the plan, field by field, run `ant apply --dry-run -v agents/summarizer.md environments/cloud.yaml`. For an actual sync with confirmation, drop `--dry-run -v`: the plan appears, followed by a (y)es / (n)o / (d)etails question that works only in a terminal. For bringing all files already listed in `claude-lock.json` up to date afterwards, pass no arguments at all. Each of these is a form of `ant apply`, the sync command in Anthropic's `ant` CLI, version 2.18.0 or newer.